`Require human review of every message` is an Enterprise-plan setting for Claude Tag, which is Claude working in Slack channels. An Owner turns it on in the Personal connectors settings on the Claude Tag admin page, the settings for members' own claude.ai connectors. With it on, the requester has to review every result before it posts. The setting limits what reaches the channel; it does not limit what Claude Tag reads.